**Q: My single request with `max_tokens=300_000` has been running in a Claude batch for 70 minutes. Is it stuck, and am I paying a premium for this?**

That duration is within the normal range. With extended output, the Message Batches API beta enabled by the `output-300k-2026-03-24` header, one 300,000-token response can take over an hour. Schedule these batches with the 24-hour processing window in mind, since a batch can expire without completing in that time.

There is no premium: standard batch pricing applies, which is 50 percent off standard API prices. Confirm the model while you wait. Extended output needs one with a batches ceiling in the output limits table, and on Claude Opus 5.6 or Claude Sonnet 5.6 requests above 128,000 output tokens fail, possibly without a visible error until the batch ends.